The owner of a small clothing label wishes she could hand an assistant a campaign idea and a spending cap, then let it buy what it needs along the way.

Magnific, the AI creative platform, has described a plan for this; it is work in progress and not a finished feature. Magnific said it was working with Stripe to add agentic payments to its MCP server, the connection that lets people in Claude use Magnific's tools without opening the app. The payments would run through the Machine Payments Protocol, an open standard Stripe co-authored so agents can pay for services themselves.

Under the plan, given the brief "a launch campaign for the new collection, no more than $50," Claude would price each step, generate the assets and pay as it goes.